The Azure Instance Metadata Service (IMDS) is the local token endpoint for VMs and VM Scale Sets that have a managed identity attached. For Claude API Workload Identity Federation, the workload asks IMDS for a Microsoft Entra JWT and afterward exchanges it with Anthropic. The request uses these values:

```text
URL:         http://169.254.169.254/metadata/identity/oauth2/token
Header:      Metadata: true
api-version: 2018-02-01
```